`AnthropicVertex` creates the SDK client for Claude Models on Google Cloud (Google managed). Several languages use another name: `AnthropicVertexClient` in C#, `vertex.WithGoogleAuth()` in Go, `VertexBackend` in Java, `Anthropic\Vertex\Client` in PHP, `Anthropic::VertexClient` in Ruby and `vertex::Client` in Rust. When sending user profile IDs, which attribute requests to end customers, use the latest version of this client. It accepts the ID in its user profile argument and sends the `anthropic-user-profile-id` header.